The text watermark from Anthropic was announced for three models in the Claude Platform release notes of November 3, 2026: Claude Mythos 5, Claude Opus 4.7, and Claude Sonnet 4.6. Text that they generated carried the watermark on supported platforms. An exception applied to Claude Sonnet 4.6, where a request with a non-default `temperature`, `top_p`, or `top_k` might produce text without the watermark.